**Which OAuth clients pair with Tunnel OAuth configuration**

Tunnel OAuth configuration, a setting on an MCP server's connector in Claude Enterprise, stores the OAuth URLs that Claude uses when the server is reached through an MCP tunnel. Use it with one of two client approaches: dynamic client registration, or your own OAuth client that you registered with the authorization server. As soon as the Owner enables the setting, the connector form selects **Your own OAuth client**.